**Q: If someone pastes a link into a message to my Managed Agents agent, can the agent fetch it? Which setting covers that?**

The setting is `user_input`, inside `url_sources` in the `web_fetch` tool config. `url_sources` describes where fetchable URLs may come from, and `user_input` determines whether URLs in the text of user messages may be fetched. Its value is a `BetaManagedAgentsWebFetchURLSourceUserInput` or null.

Null means that nobody set it, and pasted URLs are then an allowed source. The same is true when `url_sources` as a whole is null, because that allows every source. To check your agent, find the `web_fetch` entry in the `configs` of its `agent_toolset_20260401` toolset, as returned by the beta Create Agent endpoint (`POST /v1/agents`, header `anthropic-beta: managed-agents-2026-04-01`).